**What's the bare minimum for creating an agent? And is the model always just a string?**

In Claude Managed Agents, `agents.create()` requires two fields. The first, `name`, is a human-readable label of 1-256 characters. The second, `model`, comes in two forms: a bare Claude model ID string, or an object that takes `id`, `speed`, `effort` and `inference_geo`. Use the object form when you want to set those options along with the model ID. Every other field, such as `system` or `tools`, is optional. A minimal call with the TypeScript SDK, which exposes the method under `client.beta`, looks like this:

```ts
const agent = await client.beta.agents.create({
  name: "Coding Assistant",
  model: "claude-opus-5-6",
});
```